Step 4 of Anthropic's single-agent-loop-kit skill keeps the main agent's prompt edit small when a subagent becomes a tool. The subagent is removed from the list of agents the main agent can hand off to and from every rule that names it, which leaves the tool as the only way to reach it in the variant being scored. At most one sentence is added on when to call the tool, since the tool's description should do most of that work. Each touched line is listed in `change.md`, because this edit is the one part of the change every task shares.